# Troubleshooting: tool definitions load upfront although `ENABLE_TOOL_SEARCH=true`

**Symptom.** A Claude Agent SDK agent loads all of its tool definitions at the start, even though tool search (on-demand discovery of tools) should be active.

**Background.** Setting `true` adds nothing over leaving `ENABLE_TOOL_SEARCH` unset. Both turn tool search on, and both have the same fallbacks. Check these four causes.

**1. The model is too old.** On models earlier than Opus 4 and Sonnet 4, the SDK falls back to upfront loading. No `ENABLE_TOOL_SEARCH` value changes the outcome for a model on the SDK's unsupported-model list.

**2. The agent runs an earlier model on Google Cloud's Agent Platform.** The cutoff is later there. Claude Opus 4.5, Sonnet 4.5, Haiku 4.5, and later have tool search on by default. Earlier models get upfront loading because their serving stacks reject the required beta header, and the variable can't override that. Check the version too: before Claude Code v2.1.221, the SDK disabled tool search for every Agent Platform model unless `ENABLE_TOOL_SEARCH` was set.

**3. The deployment is on Microsoft Foundry and hosted on Azure.** These deployments don't support tool search and reject it server-side. The SDK detects the rejection and loads definitions upfront for that deployment. The refusal comes from the deployment itself, so the variable has no effect on it.

**4. `CLAUDE_CODE_DISABLE_EXPERIMENTAL_BETAS` is set.** This variable keeps tool search off, and setting `ENABLE_TOOL_SEARCH` yourself doesn't override it. On Claude Code v2.1.227 or later, your organization can keep tool search on under this variable through managed settings, depending on how you sign in and connect.